**The speaker button in the Code tab**

The speaker button sits in the session's title bar in the Claude Desktop app's Code tab and controls theme sound from a Claude Code mod (Claude Code v2.1.329 or later). When it's crossed out, sound is off; select it to turn sound on, and its icon turns blue. The menu next to it changes the volume or turns off the background noise. To try a mod's sound, save the mod's directory under `~/.claude/skills/` and send a first message in the Code tab to start a local session.